**So say I'm chatting away in unified Claude and suddenly I need it to run some code or dig into a file. Do I have to open a new conversation somewhere else, or what happens?**

You stay where you are. In unified Claude, the beta that Anthropic announced on October 8, 2026 to combine chat and Cowork for Team and Enterprise plans, every conversation starts as a chat. When a task needs to run code or work with files, Claude continues the same conversation in a cloud environment that Anthropic manages. The exchange carries on as one conversation, so there is no need to have picked chat or Cowork beforehand.